An online shop's back-office agent has dozens of tools, and a config step sets `defer_loading` on every entry in the list. After the developer adds support for a slow catalog re-index, each request comes back with a 400 error.

The culprit is the new entry. The re-index uses async tools on the Claude Messages API, which require the wait tool (`wait_20261101`), the tool Claude calls to pause until a running call's result arrives. Apart from its own optional `max_wait_seconds`, it takes one of the usual optional properties, `cache_control`, as any tool does. It accepts none of the others, such as `strict`, `defer_loading`, `allowed_callers` and `eager_input_streaming`, and the API returns a 400 error for any of them.

The config step should skip this entry and leave it plain:

```json
{ "type": "wait_20261101", "name": "wait", "max_wait_seconds": 600 }
```

A model older than Claude Opus 4.8 also returns a 400 error for it.